To produce several clear versions of a headline and description for a ChatGPT ad, a user can supply the claims made about their product and landing page and have variants drafted from that material. In the independent Claude plugin OpenAI Ads Optimizer by Automations.app, this drafting job belongs to the skill named ad-copy-variant-studio.